A ski resort's developer inherits forty scripts that manage the company's Claude Console organization and wants a quick way to sort out which ones need a stronger credential than an API key.

The Admin API labels certain requests as sensitive actions, and they come in three groups:

- **People and access:** requests that change who has access, such as `POST /v1/organizations/invites`.
- **Storage and encryption:** requests that change where data is stored or how it's protected, such as `POST /v1/organizations/external_keys`.
- **Security and monitoring:** requests that affect how the organization is protected or monitored, such as `POST /v1/organizations/ip_allowlist`.

By default, each sensitive action is sent with an access token. That token needs the `org:admin` scope in every case but one: `POST /v1/user_profiles/{user_profile_id}/providers/google/data_controls` needs `user:developer` or `workspace:developer` instead.